**Why a pasted GitHub branch link fails marketplace validation**

A branch page URL ending in `/tree/main` is rejected with `400` when a Claude Enterprise organization asks the Plugins API to validate a marketplace repository. Only the owner and repository may follow `https://github.com/`, though a trailing `.git` is fine. Other hosts, credentials in the URL, ports besides 443 and 80, more than 2,048 characters, a missing URL, extra fields and non-object JSON bodies fail the same way. These checks belong to `POST /v1/organizations/plugin_marketplaces/validate_repository`. The branch goes in `ref`, as in this Python SDK call:

```python
client = anthropic.Anthropic()

report = client.organization.plugin_marketplaces.validate_repository(
    repository_url="https://github.com/example-org/claude-plugins",
    ref="release-candidate",
)
```